**During code review someone flagged a wrong MCP tool name in our agent config as high severity. Seems dramatic. Wouldn't the worst case be a tool that doesn't work?**

The reviewer is right, because the tool keeps working without the restriction you wrote. In Claude Managed Agents on Amazon Bedrock (beta), a `configs` entry in an MCP toolset applies only to the tool with that exact name. A mismatch raises no error, and the real tool follows the toolset's `default_config`.

Two things can go wrong:

* A tool that the entry was supposed to disable can stay enabled.
* When the toolset's permission policy is `auto` or `always_allow`, a call that the entry was supposed to hold for approval can run without it.

`auto` is the default policy for MCP toolsets where it's available, so the second case can arise without any unusual setup. Take each name from the AgentCore Gateway's tool list.